**Q: I just got Claude Cowork and I'm honestly a bit lost. What do I actually need to do first before it's useful?**

Three basics get you started. First, set up folder access and connectors. Claude Cowork works directly with files on your computer and with your connected tools, so this setup comes at the beginning. Second, delegate your first task, meaning you hand Claude a complete piece of work rather than asking a single question. Third, review Claude's plan for that task before Claude makes any changes on your machine. Those three steps, setup, delegation and plan review, are the basics of getting going with Claude Cowork, which can also work with your browser.